**The EFS Terraform file in both setup routes**

The Terraform file for an Enterprise Frontier Safeguards (EFS, in beta) bucket on Google Cloud is downloaded from the Claude Console whichever route you take. Applying it produces the bucket, its encryption key, custom roles and grants to Anthropic's accounts, and it readies the bucket for Transcripts and Safety Cases.

| Route | Sequence |
| --- | --- |
| Claude Console | Download, apply, test |
| Admin API | Register through the API, download, apply, activate through the API |